**Someone may have copied our tunnel's `data/` directory. We revoked the CA and everything broke. How do we get requests flowing?**

*Claude Enterprise MCP tunnel on Docker Compose. A teammate suggests putting the same CA back.*

Don't put it back. The `data/` directory can hold the private key of your certificate authority (CA), and a CA whose key could be exposed must never be added to the tunnel again. The outage is the expected result: once a CA is revoked, requests fail immediately on any install that still uses it. With adding it again ruled out, replacing the CA is what restores requests. A possibly exposed CA key also calls for the compromise response, which permanently archives the tunnel and sets up a new one with new tokens and a new CA.